**How many wrapped MCP tools fit on one agent?**

*Big MCP server, lots of tools, wrapped as custom tools through a self-hosted worker. Does the whole server count as one item on a Managed Agents agent?*

It doesn't. In Claude Managed Agents (beta), the agent's `tools` array is capped at 256 entries, and every MCP tool you declare as a `custom` tool takes a slot of its own. The built-in toolset, `agent_toolset_20260401`, occupies one further entry.

An agent that includes the built-in toolset and nothing else therefore has room for 255 wrapped tools. Any other entries in the array reduce that number. If the server exposes more than fits, trim the list and declare just the tools you intend the agent to use.